**Q: My understanding is that every typed-in number in a comps sheet built with Anthropic's comps-analysis skill needs its own comment, even the estimates. Correct?**

Yes. The comps-analysis skill in Anthropic's financial-services repository requires a cell comment on all hard-coded inputs, meaning values typed in instead of calculated. Sourced data gets an exact citation, such as "Q4 2024 10-K filing, page 42, line item 'Total Revenue'" or "Bloomberg Terminal - MSFT Equity DES, accessed 2024-10-02". An assumption gets its reasoning, such as "Assumed 15% EBITDA margin based on peer median, company does not disclose". Hyperlinks to the SEC filing, data source or report are added when possible. The skill's stated reason is that this enables audit trails, data verification, assumption transparency and future updates.